A sales operations manager spends most of her working day in Claude, and she keeps leaving it to check what a customer agreement says or where a deal's paperwork stands. She wants to ask those questions in the place where she already works.

Juro contracts, a listing in the Claude marketplace, addresses this. It offers Juro's MCP server, the connection through which a user can access contract intelligence directly from Claude. The listing describes its purpose as letting people query and work with contracts throughout the lifecycle, so it applies across a contract's stages.

To set it up, she opens the Juro contracts page at https://claude.com/marketplace/plugins/juro and selects "Add to Claude", which opens in a new tab.